**Readable by the proxy, not writable**

On a VM, the account running Claude Code's self-hosted Agent Proxy should be able to read its secrets file without being able to alter it. Ownership `root:agent-proxy` with mode 640 achieves that:

```bash
sudo install -m 640 -o root -g agent-proxy secrets.yaml /etc/agent-proxy/secrets.yaml
```

This YAML file lives on the same machine as the proxy and holds the entries behind `secret:<id>` references. The proxy finds it through the path in the environment variable `SELF_HOSTED_AGENT_PROXY_SECRETS_FILE`.